**Holding back one call in eager mode?**

*Anthropic Python SDK tool runner, `run_tools_eagerly=True`, `stream=True`. Want most calls immediate, some delayed. How?*

With those two options on `client.beta.messages.tool_runner()`, each tool normally runs as soon as the model finishes writing its call. To hold a particular call, pass it to `runner.defer_tool_call()` when you see it in the stream. It won't have run yet at that point, and it stays held until your loop body ends.

`runner.deferred_tool_calls` lists the held calls. Read it after the stream ends, outside the event loop but still inside the loop body:

```python
for stream in runner:
    for event in stream:
        if event.type == "content_block_start" and event.content_block.type == "tool_use":
            if event.content_block.name == "delete_file":
                runner.defer_tool_call(event.content_block)

    held = runner.deferred_tool_calls
```